Before launching an agent that refactors infrastructure configuration across many files, a platform engineer has to choose how long each Claude API response may run. A cut-off attempt would waste a lengthy session.

The setting is `max_tokens`, the backstop on output length. For agentic work, 64,000 is the value to set, and it is also the published starting point at the `xhigh` or `max` levels of the effort parameter. Where a single cut-off attempt is costly, as it is here, the value can go up to the model's maximum output. Responses that large should be streamed.

One check comes first. The Effort parameter documentation has a section for the target model, and a `max_tokens` value recommended there replaces the 64,000.